**I juggle lots of Code sessions in Claude Desktop and all my windows look alike. Is there some way to tell them apart, or to switch sessions inside one window?**

There is. Claude Desktop v19.39161.4 (December 18, 2026) added several things to each Code session window: its own sidebar for switching sessions, its own split view, and a name and a color that you choose. You open a session window with File > New Window. Giving each window a different name and color solves the lookalike problem, and the sidebar lets you change sessions from within the window.

One exception applied. Third-party deployments, where Claude Desktop uses a provider such as Amazon Bedrock, Vertex AI or Foundry, didn't get these additions in v19.39161.4.